Hunting for an on switch, the developer of a job-posting generator has spent an afternoon looking for a header or request field that makes Claude's drafts identifiable as AI-written. No such step is required.

Text generated by supported Claude models already carries Anthropic's text watermark, and requests don't need to change to get it. The generator can keep sending the same calls it sends today.

One caveat deserves a check. On Claude Opus 4.6, Claude Sonnet 4.6, Claude Opus 4.5, Claude Sonnet 4.5, Claude Haiku 4.5, and Claude Opus 3, setting the sampling parameters `temperature`, `top_p`, or `top_k` to a non-default value might leave the output without the watermark. If the job-posting tool uses one of those models and depends on the watermark, the developer omits all three parameters. To confirm model and platform coverage, consult the support article "How Claude marks AI-generated content."